**Cache entries that expire before anyone reads them**

A Claude prompt cache entry lives only for its TTL, 5 minutes by default, so one written during batch processing would probably be gone by the time the follow-up request runs. Batch work also has no time-to-first-token to improve, and improving that figure is the purpose of loading a prompt into the cache early. For these reasons the Claude API does not accept the pre-warming value `max_tokens: 0` inside a Message Batches request.